# Code review: porting a Claude token count from Amazon Bedrock to Google Cloud (Google managed)

A teammate adapted a curl script that calls the Token Count API (the beta Messages API call that counts tokens without creating a Message) from Amazon Bedrock to the Google managed offering on Google Cloud. The draft kept several Bedrock habits:

```bash
curl https://aiplatform.googleapis.com/v1/messages/count_tokens \
    -H 'Content-Type: application/json' \
    -H 'anthropic-version: 2026-10-21' \
    -H "Authorization: Bearer $(gcloud auth application-default print-access-token)" \
    -d '{"model": "anthropic.claude-opus-5-5", "messages": [{"content": "Hello, world", "role": "user"}]}'
```

**Path.** `/v1/messages/count_tokens` is carried over from Bedrock. Google managed expects the project and location in the URL, followed by `publishers/anthropic/models/count-tokens:rawPredict`. The slot after `models/` holds `count-tokens:rawPredict`, so please don't put the Claude model name there. The model stays in the body's `model` field.

**Model ID.** `anthropic.claude-opus-5-5` is the Bedrock spelling. Drop the `anthropic.` prefix and send `claude-opus-5-5`.

**Version.** Bedrock takes `anthropic-version: 2026-10-21` as a header, as do Claude Platform on AWS, Microsoft Foundry and Google Cloud's Anthropic managed offering. For Google managed, move it into the JSON as `"anthropic_version": "2026-10-21"`.

**Headers.** Once the version has moved, two headers remain: `Content-Type: application/json` and the `Authorization: Bearer` token. That pair is the whole header set in the standard Google managed request.

The revised call:

```bash
curl https://aiplatform.googleapis.com/v1/projects/$ANTHROPIC_VERTEX_PROJECT_ID/locations/global/publishers/anthropic/models/count-tokens:rawPredict \
    -H 'Content-Type: application/json' \
    -H "Authorization: Bearer $(gcloud auth application-default print-access-token)" \
    -d '{"anthropic_version": "2026-10-21", "model": "claude-opus-5-5", "messages": [{"content": "Hello, world", "role": "user"}]}'
```